Under the alts-brief skill in Anthropic's Claude for Financial Advisors plugin, a field that only one alternatives platform returns is taken from that platform, and the brief says so, for example "vintage year per Addepar". A platform that answered without the field, or returned it empty, offers no figure to set against the other's. The skill also covers rounding of NAV (net asset value): where two platforms' NAVs agree only because one platform rounds, each is shown as its platform gave it and the unrounded one is used.